**Telling Claude how a project is tested and how work proceeds**

A CLAUDE.md file can answer two practical questions about a project. For how it is tested, the file pairs each test command with its coverage and notes any conventions:

```markdown
- `<test command>` - <what it tests>
- <testing convention or pattern>
```

For how development work is carried out, it records timing and preferred approaches:

```markdown
- <when to do X>
- <preferred approach for Y>
```

These lists appear under the headings Testing and Workflow, respectively, in the templates that the claude-md-improver skill carries within the claude-md-management plugin of Anthropic's claude-plugins-official repository.